Ingrid manages Windows desktops for a manufacturing plant. Her onboarding script writes the company's git settings into each user's personal git configuration, and she has noticed that this does nothing for the plugin repository that keeps failing to load.

Claude Desktop on 3P clones a git plugin marketplace, the repository containing the `marketplace.json` plugin catalog, using git's system-level configuration. It skips settings made with `git config --global`. Any setting that the clone needs, such as `http.sslBackend`, has to go in the system-level file on each device.

On Windows, Ingrid opens a terminal as an administrator and writes each setting in this form:

```powershell
git config --system <key> <value>
```

She repeats that on every device. Afterward, clicking **Retry** in the banner on the **Plugins** page loads the marketplace's plugins without restarting Claude Desktop, provided the setting addressed the cause.